In a stream, client-side fallback does less for Claude Haiku 5.5 than the feature's general description suggests. This beta Claude SDK middleware retries refused Messages API requests and redeems fallback credit for you, but refusals from Claude Haiku 5.5 have no credit token. As a result, the TypeScript, C#, Java, and Ruby SDKs never retry them while streaming. The Python, Go, and PHP SDKs retry them only before any output. Check the stop reason after streaming.